**I'm forecasting spend for a Claude API agent that will grow from two tools to several hundred. Does cost scale with the tool count?**

That depends on how you load them. Anthropic measured this on an earlier Claude model with an issue-triage agent, growing the catalog to 502 tools. When every definition was loaded, the run cost followed the schema tokens on each request and climbed from $0.55 to $1.02. When the extra tools were marked `defer_loading` behind tool search, so that definitions loaded only when needed, the run cost held at $0.56 at every catalog size. Treat those dollar figures as specific to that agent and model; the shape of the two curves is what to plan around.